**No scripts or database access for Tres Finance ERP rule work**

Building ERP accounting rules for a Tres Finance organization from Claude Code does not call for scripts or a database connection. The reason is that data fetching, validation, and rule application are all handled by a single channel, the tres-finance MCP server. This is how the `tres-erp-rule-suggestions` skill in the TRES Finance plugin is designed to operate when it guides a user through mapping transactions to accounting entries.